A solar-installer marketplace is filling in the settings file that will send its quote-drafting agents through Amazon Bedrock, and the developer wants to know which lines are needed and which can wait. For a self-hosted Claude Managed Agents server, the block looks like this:

```yaml
inference:
  provider: bedrock
  region: us-east-1
  #model_id_prefix: global.anthropic.
  #model_id_overrides:
  #  claude-opus-5-6: us.anthropic.claude-opus-5-6
```

`provider` and `region` are the active lines; the commented ones are optional. With no prefix set, the server puts `us.anthropic.` in front of each model ID, which names a cross-region inference profile. Uncommenting `model_id_prefix`, for instance with `global.anthropic.`, switches to another family of profiles. `model_id_overrides` maps an individual Claude API ID to the ID that the AWS account uses.